**Resource limits and output filtering in MCP code mode**

Resource limits and output filtering are two safeguards for a Model Context Protocol (MCP) host that implements programmatic tool calling (code mode), the pattern in which model-written code runs in a sandbox and calls MCP tools. Resource limits means setting timeouts and memory limits on sandbox execution, which prevents runaway scripts. Output filtering means validating and truncating the sandbox's console output before it is fed back to the model. Truncation alone does not prevent exfiltration of data between servers.